**Building a history sidebar**

Samuel wants his internal chat tool to show past conversations in a sidebar, where people can reopen, rename and label them. He had started parsing transcript files himself. The Claude Agent SDK for Python provides functions for each of these jobs, added over three releases.

Version 0.1.46 added the top-level functions `list_sessions()` and `get_session_messages()` for retrieving past session data. Version 0.1.49 added `rename_session()` and `tag_session()`, the latter with Unicode sanitization. Version 0.1.50 added `get_session_info()` for retrieving session metadata, together with `tag` and `created_at` fields on `SDKSessionInfo`.

Samuel fills the sidebar with `list_sessions()`, loads a chosen conversation with `get_session_messages()`, and connects his rename and label buttons to `rename_session()` and `tag_session()`. Showing the `tag` and `created_at` values requires version 0.1.50 or later.